Python interpreter state, in the Claude API's code execution tool, covers things such as variable bindings. It persists across requests under three conditions: the tool version is `code_execution_20260120` or later, programmatic tool calling (code in the sandbox calling the request's other tools) is in use, and the requests reuse the same container. Claude Haiku 4.5 accepts the newer tool types, but programmatic tool calling and state persistence aren't available on it, so those versions behave like `code_execution_20250825` there.